**Following the sync sources attached to a Claude project**

Connecting a sync source to a Claude project's knowledge base, updating its configuration and disconnecting it are each logged in the Compliance API activity feed. Every such record names the project in `claude_project_id`, the source in `claude_project_sync_source_id`, and includes a `provider` string. A connection appears as `claude_project_sync_source_created`, a configuration update as `claude_project_sync_source_updated`, and a disconnection as `claude_project_sync_source_deleted`. This request returns the disconnections only:

```
GET /v1/compliance/activities?activity_types[]=claude_project_sync_source_deleted
```